**What happens if `ANTHROPIC_PROFILE` points at nothing in TypeScript?**

*We have a stale `ANTHROPIC_PROFILE` naming a profile that was deleted ages ago. It never caused trouble. Safe to leave when we move `@anthropic-ai/sdk` to v1?*

Fix it or unset it. TypeScript SDK v0 skipped a missing profile, but v1, which uses Claude API version `2026-10-21`, throws an `AnthropicError` on the first request.

The variable matters when no credential is passed in code and neither `ANTHROPIC_API_KEY` nor `ANTHROPIC_AUTH_TOKEN` is set, because those come earlier in the lookup order. After the named profile come the workload identity federation variables and then the active profile on disk. Calling `loadConfig()` without an argument goes through that same order and fails with the same error.